Most projects moving from 0.x to 1.x of the `anthropic` Python SDK find nothing to edit in their custom headers. A review only needs to ask two questions. Is any value a `bytes` object? If so, `.decode()` it, since 1.x raises on it. Does any code spell a name two ways in order to transmit two lines? If so, join the values with a comma. The second question comes from the SDK's case-insensitive header matching, under which a later entry replaces an earlier one.